**Q: I've been poking around the viewer template that ships with the algorithmic-art skill. Which bits is Claude told to leave alone?**

The algorithmic-art skill in the anthropics/skills repository labels four parts of `templates/viewer.html` as FIXED, meaning Claude must always include them exactly as shown. The layout structure is one: header, sidebar and main canvas area. The Anthropic branding is another, covering UI colors, fonts and gradients. The sidebar's Seed section is fixed too, with its seed display, Previous/Next buttons, Random button, and jump-to-seed input with a Go button; the seed is the number that makes a piece reproducible. The last fixed part is the sidebar's Actions section.